An Okta API integration, a `listUsers` endpoint shared with Falcon Fusion SOAR, a workflow that lists users on demand, and a UI extension that displays the results can all be requested from Claude in one prompt describing a Falcon Foundry app. That combination is the usage example given in the marketplace listing for the CrowdStrike Falcon Foundry plugin.